Late on a Friday, Marcus finds that his customer-support video widget has nothing to start the camera with: the variable meant to control audio and video is undefined. His code fetches it on the line before the user enters the call. The Zoom plugin's video-sdk skill, in Anthropic's knowledge-work-plugins repository, names this as "THE #1 MISTAKE" with the Zoom Video SDK for Web. Calling `client.getMediaStream()` before `client.join()` completes leaves the stream undefined.

```javascript
// WRONG - stream will be undefined!
const stream = client.getMediaStream();
await client.join(...);

// CORRECT - get stream after join
await client.join(...);
const stream = client.getMediaStream();
```

Marcus swaps the two lines and keeps the `await` on `client.join()`, so the stream is requested only after the join has finished.